Phase 3 of `/plugin-dev:create-plugin`, the plugin-dev toolkit's guided command for Claude Code plugins, names the design points to resolve for hooks, MCP and settings. Hooks, the event-driven component, need their events chosen, a decision between prompt-based and command-based, and validation criteria. MCP (Model Context Protocol) integration needs a server type, authentication and a choice of tools. Settings, the user configuration component, need their fields, the split between required and optional, and their defaults.